**Java setup for Claude through Amazon Bedrock with US routing**

*Our team has AWS credentials configured already, and we'd like a Java service to call Claude Opus 4.6 on Bedrock's US endpoint. What does the wiring look like with Anthropic's Java SDK?*

Attach a Bedrock backend to the client builder. `BedrockBackend.fromEnv()` uses the default AWS credential provider chain. On the request, a model ID starting with `us.` picks the US regional endpoint (CRIS) on `bedrock-runtime`:

```java
import com.anthropic.bedrock.backends.BedrockBackend;
import com.anthropic.client.AnthropicClient;
import com.anthropic.client.okhttp.AnthropicOkHttpClient;
import com.anthropic.models.messages.MessageCreateParams;

void main() {
    AnthropicClient client = AnthropicOkHttpClient.builder()
        .backend(BedrockBackend.fromEnv())
        .build();

    var message = client
        .messages()
        .create(
            MessageCreateParams.builder()
                .model("us.anthropic.claude-opus-4-6-v1")
                .maxTokens(256)
                .addUserMessage("Hello, world")
                .build()
        );
}
```

One caution applies to models numbered 4.6 or lower: the newest SDK defaults to API version `2026-10-21`, which can produce a 400 error on Bedrock, so keep an earlier SDK version pinned.